In Ruby code for the Claude Messages API, the `display` field of the `thinking` parameter, which sets the text that thinking blocks hold, is written according to how the parameter is built. A plain hash uses the key `display:`, matching the API's own field name. The typed Ruby class names the same field `display_`, ending in an underscore. The hash form looks like this:

```ruby
thinking = {type: "adaptive", display: "summarized"}
```